**`forceLoginMethod` without a gateway URL**

In Claude Code's managed settings, `forceLoginMethod` isn't enough on its own to connect developers to a Claude apps gateway, the self-hosted service between Claude Code clients and a model provider. When it is set with no `forceLoginGatewayUrl`, the developer is left at a "Contact your IT administrator" message. The terminal's login picker offers no gateway option either. Set both keys together:

```json
{
  "forceLoginMethod": "gateway",
  "forceLoginGatewayUrl": "https://claude-gateway.internal.example.com"
}
```